A vulnerable server or bridge is a local Model Context Protocol (MCP) threat in which a legitimate, unmodified component is the attacker's way in. Local bridges, which connect stdio clients to remote servers, have had critical flaws that were triggered by nothing more than connecting to a malicious endpoint. Local developer tools listening on a port have also been exploited directly from a web page.